**Reading "admin" on a user record**

This fragment of a Claude Compliance API user record says that Priya Sharma's built-in membership level in the listed organization is admin:

```json
{
  "full_name": "Priya Sharma",
  "organization_role": "admin"
}
```

The level could also be `user`, `developer`, `billing`, `managed`, `claude_code_user`, `membership_admin`, `owner`, or `primary_owner`. It says nothing about custom role-based access control (RBAC) assignments, which form an independent axis returned by List roles. The built-in level is always carried in `organization_role`.